**Q: Am I right that Claude is used across most of Jane Street, and not by one team only?**

Yes. Anthropic's case study on Jane Street, the global trading firm, says Claude is deployed nearly wall-to-wall across the organization. Adoption built up over time: after the firm saw a step-change in agent performance with Claude 3.7 Sonnet, AI adoption accelerated across Jane Street with each successive model generation. Teams built AI into their daily work in three areas that the case study names, which are research, engineering and design. The word "nearly" is part of the claim, so the case study describes coverage that is close to complete.